# Specification: recording attempts in a Claude eval runner

These requirements apply to a runner that tests a Claude-powered app and writes output in the `/claude-api build-eval` layout. A "rep" is one repetition of a case, and resume skips any `(case, rep)` key already present in `results.jsonl`.

**R1. Served model.** The runner takes `model` from the response, never from its own configuration.

**R2. Mismatch.** When the response's `model` differs from the requested one by more than documented alias-to-snapshot resolution, the attempt fails loudly. A provider fallback or capacity reroute invalidates the comparison being run.

**R3. Cross-check.** A silent fallback may leave no sign in response fields. Where the provider exposes usage or billing records, the run's aggregate is compared against them.

**R4. Unscorable attempts.** Served-model mismatches, API errors remaining after retries, tool exceptions, grader crashes and wall-clock ceiling hits each add one line to `errors.jsonl`. The line holds the failure class, the retry count, and `model`/`usage` if the call completed.

**R5. No error rows in results.** Attempts covered by R4 stay out of `results.jsonl`. A row there would fill the `(case, rep)` key, resume would never retry the case, and a plumbing fault would count against the model.

**R6. Clipped output.** A response that reached `max_tokens` is written to `results.jsonl` with its `stop_reason` and `status` set to `truncated` rather than `ok`. The report counts such rows and excludes them from the means.

**R7. Transcript.** `traces/<id>_rep<k>.json` is a JSON list of turns. Each has `content` and a `role` of `system`, `user`, `assistant`, `tool_call` or `tool_result`; `thinking`, `name` and `attachments` are optional. A tool call and its result are separate entries, and the call carries `name` with pretty-printed arguments as `content`. Extended thinking goes in `thinking` on the assistant or `tool_call` turn it preceded.